Tool use gives an application built on the Claude API a way to turn described actions into performed ones. Claude never runs anything on its own: it can write out what an email should say or which record should change, yet only a tool can send that email, update that record or write a file. These are actions with side effects, and they are a standard reason to give Claude tools. Claude emits a structured request, and code carries out the operation.